# Briefing: Safeguards in the product-legal Setup Skill

For teams rolling out the `product-legal` plugin from Anthropic's repository anthropics/claude-for-legal, its `cold-start-interview` skill contains several provisions about file access, earlier setups and connector status.

**File access.** If the working directory is inside a project, Claude is instructed to say once that a project-scoped install reads files only in that directory. The user either carries on and moves files into the folder or pauses to reinstall user-scoped, with QUICKSTART.md as the reference. No warning appears when the working directory is the user's home directory.

**Earlier profiles.** A populated CLAUDE.md, with no `[PLACEHOLDER]` markers, may remain at the old cache path `~/.claude/plugins/cache/claude-for-legal/product-legal/*/CLAUDE.md`. If the config path has none, the skill has Claude copy the file there and display what was migrated.

**Repeated questions.** Practice setting, company name, industry, what the company sells, size, jurisdictions, regulators, risk appetite and escalation names belong to a company profile shared across the legal plugins and are not to be re-asked if it exists. Playbook positions, review framework, house style and supervision model are among the questions each plugin keeps.

**Connector changes.** Connecting or disconnecting an MCP connector calls for this command, which rechecks the launch tracker, document storage and Slack and refreshes the config's `## Available integrations` section without a new interview:

```
/product-legal:cold-start-interview --check-integrations
```

**Connector status.** A ✓ requires a successful MCP tool call. Untested connectors get ⚪ and a one-line how-to. Declarations in `.mcp.json` alone never earn a ✓, since users would wrongly assume the tool works.